**Our CI job writes one CSV per prompt variant. What are the steps to get from those files to a hillclimb `report.html`?**

The built-in hillclimb adapter is meant for data laid out like `.claude/hillclimb/<flow>/`, so a folder of CSVs takes two steps of your own. First, write a function that reads the CSVs and returns a dict matching the hillclimb state schema (v2). At minimum it holds `metrics`, `variants` with the baseline first, and `examples`, where each example carries `id`, `prompt` and `results`. Second, hand that dict straight to the renderer:

```
render.render(state)
```

Here `state` is the dict your function returned. The script `build-report.mjs` contains the one-liner for this call, which you can follow. Optional fields that your CSVs lack are simply hidden in the report.